**One restricted file for a Helm tunnel's logs**

An engineer responding to a compromised MCP tunnel in Claude Enterprise needs logs from all containers of the Helm install, present and previous, timestamped and saved with restrictive permissions, within 1 minute. A two-pass `kubectl logs` loop does it:

```bash
for p in false true; do
  (umask 077; kubectl logs -n mcp-tunnel -l app.kubernetes.io/instance=mcp-tunnel --previous=$p \
    --all-containers --prefix --timestamps --tail=-1 --ignore-errors --request-timeout=20s >> ~/tunnel-logs.txt)
done
```

Swap in the install's own name if it isn't `mcp-tunnel`, and pick a new file name for every further install. Copy the result, which may contain sensitive data, to a safe system without delaying the stop of the stack.